`marketplace_app:master` is the Zoom classic OAuth scope for viewing and managing sub accounts' marketplace app info. Its description mentions both viewing and managing, yet the Zoom plugin's scope reference in anthropics/knowledge-work-plugins associates only one API with it, Create apps. The scope is listed under the Marketplace category.